The platform engineer at a growing meal-kit company has a new assignment that has nothing to do with prompts. Her teams already call Claude to write recipe cards, and she now has to script the management of the company's Claude organization. She asks which credential that script should carry.

Claude Platform treats this as its own authentication case. Managing an organization goes through the Admin API or the Compliance API, and the credentials for that work are Admin API keys and tokens.

The other Claude API methods are chosen by where the code runs: `ant auth login` on a developer's own computer, Workload Identity Federation in CI or on a server with an identity provider, and App Attest or a Developer API key elsewhere. Her recipe-card services keep whichever of those they use, while the organization-management script is set up with Admin API keys and tokens.